**Terminal49 plugin for Claude: how many tools, and what are they called?**

There are 13. The Terminal49 plugin, which tracks ocean shipments and containers, has these tools in its Claude marketplace listing, in this order:

```
get_container
get_container_route
get_container_transport_events
get_shipment_details
get_supported_shipping_lines
list_containers
list_shipments
list_tracking_requests
search_container
track_container
list_parties
summarize_containers
search_docs
```

Five of the names begin with `get_`, four with `list_` and two with `search_`. The remaining two are `track_container` and `summarize_containers`. All 13 names are written in lowercase with underscores between the words.